**Q: Where are the knobs for web access in Claude Managed Agents? I want search limited to a few sites and fetched pages kept short.**

They live on the `configs` entry of the agent toolset, which is where the `web_search` and `web_fetch` tools are configured in Claude Managed Agents (beta). Five settings are available:

- `enabled` turns the tool on or off.
- `allowed_domains` restricts which sites can be reached by listing the permitted ones.
- `blocked_domains` restricts reach by listing the forbidden ones.
- `user_location` localizes search.
- `max_content_tokens` caps the amount of fetched content.

For your case, list the sites in `allowed_domains` and set `max_content_tokens`. Check the environment as well: when it uses `limited` networking, its `allowed_hosts` list also applies to both tools.